`claude-for-financial-advisors:source-extract` is the subagent that performs data reads for the estate-and-tax-brief skill in Anthropic's Claude for Financial Advisors plugin. Each instance queries one system, such as the CRM or the estate platform, and hands back a filled schema block. These subagents are told not to interpret, match or flag anything in what they retrieve. Step 5 of the skill runs a comparison that needs both sides as raw normalized lists, and early interpretation would pre-empt it with a read that can't be audited.